**Claude Tag (beta)**

Claude Tag, a beta feature, lets users tag @Claude in any Slack thread, where it picks up the team's context. Anthropic's examples for advisory teams include asking it to pull details before a review, turn a thread into follow-up tasks, or flag what needs an advisor's call in a channel. Everyone sees the answer. Admins decide which tools it can reach.